Slow Python cells are a risk in programmatic tool calling on the Claude API (code in the sandbox calling a request's other tools), since each cell is limited to 90 seconds of wall-clock time. Claude can plan around that limit when the tool description mentions it. Of the two versions that share a runtime, `code_execution_20260120` and `code_execution_20260521`, the second is the one whose description does so. The Python SDK entry is:

```python
tools=[{"type": "code_execution_20260521", "name": "code_execution"}]
```